**Reference: the 19 tools of the IP Author plugin**

The Claude marketplace lists IP Author as a patent search and analysis plugin, built around US prosecution data and IP Author's 183M-publication global patent corpus. Its listing names 19 tools, which can be sorted by name into three groups. The grouping below is a study aid, since the listing itself presents the tools as a single list.

**Seven tools share the prefix `application_`:**

- `application_citations`
- `application_claim_evolution`
- `application_document_body`
- `application_filewrapper`
- `application_precedents`
- `application_response_arguments`
- `application_spec`

**Nine tools are named for searching or analysis:**

- `search`
- `prior_art_search`
- `filewrapper_search`
- `freedom_to_operate`
- `landscape`
- `landscape_status`
- `evidence_of_use`
- `sep_analysis`
- `examiner_compare`

**Three tools are named for documents and downloads:**

- `document_upload`
- `document_status`
- `bulk_download`

A few patterns make the names easier to keep straight. Two separate tools contain the word "filewrapper": `application_filewrapper` belongs with the prefixed group, and `filewrapper_search` belongs with the search tools. Three names contain "search", namely `search`, `prior_art_search` and `filewrapper_search`. Two names end in `_status`, which are `landscape_status` and `document_status`. The word "document" appears three times, in `application_document_body`, `document_upload` and `document_status`, and only the first of these carries the `application_` prefix.